Text returned by a subagent should not be able to pose as instructions belonging to the session. Claude Code addressed this in release 2.1.277 by changing how that text is delivered to the main agent. Two things now set it apart: the content is indented, and it sits under a header that labels it as subagent output.